`<quotes>` and `<info>` are the output tags in a sample quote-extraction prompt for current Claude models, including Claude 4.6 and later models and Claude Haiku 4.5. The prompt opens by making Claude an AI physician's assistant, then supplies `patient_symptoms.txt`, `patient_records.txt` and `patient01_appt_history.txt` as indexed `<document>` elements. It closes with this request, in which quotes come first and the diagnostic information is built on them:

```text
Find quotes from the patient records and appointment history that are relevant to diagnosing the patient's reported symptoms. Place these in <quotes> tags. Then, based on these quotes, list all information that would help the doctor diagnose the patient's symptoms. Place your diagnostic information in <info> tags.
```